Five seconds, or 5,000ms, is what an AI security server gets by default to judge a prompt or tool call frame that Anthropic sends it under Inference hooks (Claude Enterprise only). That allowance is not purely scanning time: connection setup, TLS handshake, request and response are all counted. If the organization needs a tighter or looser limit, its administrator can choose anything between 1ms and 10,000ms. The setting that holds this number is the verdict timeout.